**Where the Browser Use Demo checks message rendering**

Empty messages, None values, circular references, malformed data, Unicode and special characters, and large messages are all inputs that the Browser Use Demo test suite feeds to its MessageRenderer class. The same tests confirm how the class initializes, how it renders each message type (string, dict, ToolResult) and how it renders conversation history. In Anthropic's claude-quickstarts repository, these checks are gathered in the demo's file `test_message_renderer.py`.